Last month a birdwatching app's species-identification score rose overnight although nobody had changed the Claude prompt. A teammate had loosened a small helper file that the grader calls to match species names, so later scores measured something different from earlier ones, and no one noticed for a week.

The runner in the `/claude-api hillclimb` workflow, which tunes an app against a fixed eval, has a harness-approval gate for this problem. When a file listed in `_state.json.harness_paths` has changed since the user's last run with `--approve-harness`, the runner will not start. An unreviewed edit surfaces as a stopped round where it would otherwise have produced a silently different eval.

The gate digests only the listed files. Listing the runner and grader while omitting the name-matching helper would miss this edit again, so every file the eval command executes goes into `harness_paths`.